Anthropic's IT support example shows Claude pairing questions with knowledge base entries whose titles the questions never quote. Claude wrote the test questions itself. "Hey, I can't log into my email. I think I forgot my password." was answered from entry 1, "Reset Active Directory password". "I'm working from home today. How do I access internal resources?" was answered from entry 2, "Connect to VPN". The first reply gave the entry's four steps in their original order, and the second followed the VPN entry's sequence: install GlobalProtect, enter the address, log in.